A freelance web developer, Samir, has been hand-editing JSON every time he wants to flip a Claude Code plugin on or off, and he wonders why a plugin he only saw listed in a marketplace does nothing.

Both matters come down to the `enabledPlugins` setting, which maps `plugin-name@marketplace-name` to `true` or `false`. A marketplace plugin that has no entry in any settings scope stays off. When Samir installs one, Claude Code creates the entry itself, taking the value from `defaultEnabled`. The manual edits are unnecessary as well: enabling or disabling a plugin with `/plugin` or `claude plugin enable` makes Claude Code write the key for him. The stays-off rule is about marketplace plugins; a plugin loaded another way, such as with `--plugin-dir`, turns on or off according to its origin.